An online furniture retailer let the install generate certificates for the link between claude.ai and its inventory server. Several teammates can read Secrets in that Kubernetes namespace, and the engineer wonders what they can now see.

The retailer used the setup token option of a Claude Enterprise MCP tunnel, selected with `setupTokenSecret: tunnel-setup` under `certificates` in `values.yaml`. Under this option the install runs the setup component first. That component creates a certificate authority (CA) and the proxy's server certificate, and adds the CA through the tunnel certificate API, which is in beta. It stores both in the Secret named `mcp-tunnel`.

So the answer is that those teammates can read the CA key, as can anyone with read access to the namespace's Secrets. If the key must stay out of the deployment, the fitting option is "Your own server certificate".